**Watching the `agent-building` label**

`agent-building` is the yellow GitHub label to watch on the first run of a new Long-Horizon Coding Agent demo deployment. After the "Agent Builder" workflow is started, the deployment checklist in LEARNINGS.md says to look for the label to persist beyond 30 seconds. If it flips to `agent-complete` within 7 seconds instead, the checklist sends the deployer to the debugging tip in Part 2 of LEARNINGS.md. The demo is Anthropic's archived project for AWS re:Invent 2025.